Every test of a language-exchange app has so far found Claude's booking request at position zero of the reply, so the developer plans to read `response.content[0]` and move on.

That position is not promised on the Claude Messages API. The `content` array of a response can hold several blocks, and text blocks might come ahead of the `tool_use` block, which is the one that requests a tool call. Selecting by each block's `type` works wherever the call lands.

In the Python SDK, for a response from `claude-opus-5-6` whose `stop_reason` is `"tool_use"`:

```python
tool_use = next(block for block in response.content if block.type == "tool_use")
print(tool_use.name)
print(tool_use.input)
print(tool_use.id)
```

The `name` says which tool to run and the `input` holds its structured arguments. The `id` is the value to send back as `tool_use_id` with the result.